`ecommerce-get-started` is the setup skill in Windsor.ai for E-commerce, a plugin listed in the Claude marketplace. Its description says it sets up the plugin and gets the user to a first answer. The steps it covers are signing in to the Windsor.ai e-commerce MCP server and connecting or reconnecting platforms such as Shopify, Amazon Seller Central, WooCommerce, BigCommerce and Klaviyo.